When was each version of an agent created? For Claude Managed Agents (beta), Anthropic's `ant` CLI answers with JSON lines that hold `version` and `created_at`. The answer requires an agent ID, which a list call bounded to one result and stripped to its bare ID can supply. Passing that ID through `--agent-id` to `ant beta:agents:versions list` completes the chain:

```sh
FIRST=$(ant beta:agents list --transform id -r --max-items 1)
ant beta:agents:versions list --agent-id "$FIRST" --transform '{version,created_at}' --format jsonl
```